Before a demo, a backend engineer called Siobhan wants to know how her MCP server's order-status tool holds up when many calls arrive at once. Her plan is a shell loop with background jobs and a stopwatch.

The MCP Inspector web client has this built into its Tools tab. With the server connected and the tool selected, she clicks **Load test**, which sits beside **Execute Tool**. The panel that opens calls the tool repeatedly and concurrently, and it can run a pasted scenario in place of the single tool. The calls travel over that tab's existing connection. When they finish, the panel shows a summary of latency and error rate, which are the two things her loop was meant to measure.